**Which event follows an interrupt of a blocked child thread? (Claude Managed Agents)**

*"I'm building a state machine over the event stream. After interrupting a subagent stuck in `requires_action`, should I expect a wrap-up message from the model before it goes quiet?"*

Don't wait for one. In Claude Managed Agents (beta), a `user.interrupt` against a child thread in `requires_action` closes its pending tool calls with error tool results, and the server then re-emits `session.thread_status_idle` with `stop_reason: end_turn` directly. The model is not sampled, so the subagent generates no reply at that point.

For your state machine, treat the repeated `session.thread_status_idle` event carrying `end_turn` as the outcome of the interrupt. Handle a workflow run's thread separately, because dynamic workflows have their own rules for interrupts.